**Offboarding a customer in a single call**

When a customer leaves and an app wants none of its connections to remain on the user profile that represents them, revoking connections one by one is unnecessary. Claude Platform OAuth (beta) lets the app pass the profile's `uprof_` ID to the revocation endpoint as `user_profile_id`, which ends every connection the app holds there. If the aim is narrower and just one connection should end, the app passes that connection's `ocon_` ID as `connection_id` instead.